The office manager of a plumbing firm that uses QuickBooks wants to see how much money is in the bank, how this month compares with last, and which customers are late paying.

Anthropic's Small Business plugin covers all three through its business-pulse skill, which assigns each figure a QuickBooks tool. The current cash or bank balance comes from `cash_flow_quickbooks_account`, shown with a delta against the prior week if one is available. Month-to-date revenue, current month versus prior month, comes from `profit_loss_quickbooks_account`.

The receivables figures come from the QuickBooks invoice list. Outstanding receivables are the open or unpaid invoices. AR (accounts receivable) aging groups invoices by days since due: 0–30, 31–60 and 61+. Overdue invoices are those more than 30 days past their due date, and each is reported with the customer's name, the amount and the number of days overdue.